# How a remote MCP server admits Claude

A remote MCP (Model Context Protocol) server that people use in Claude has to decide who may call it. There are three approaches. With **OAuth 2.0**, every user signs in to your service with their own account at the moment they connect. With a **static credential**, Claude attaches an API key or bearer token to a request header on each call. With **no authentication**, the server answers anyone who has its URL.

These approaches appear as named authentication types, and their availability differs:

| Type | What it means | How you get it |
| - | - | - |
| `oauth_dcr` | OAuth 2.0 with Dynamic Client Registration (RFC 7591) | Supported by default |
| `oauth_cimd` | OAuth 2.0 with a Client ID Metadata Document | Supported by default |
| `oauth_anthropic_creds` | OAuth 2.0 with Anthropic-held client credentials | Supported; enter the client in the developer portal |
| `custom_connection` | A custom URL or OAuth client credentials entered at connection time | Contact `mcp-review@anthropic.com` |
| `static_headers` | A fixed API key or bearer token in a request header | Custom connectors on Free, Pro, Max, Ultra, Team, and Enterprise plans |
| `none` | An authless server | Supported by default |

One authentication infrastructure sits behind claude.ai, Claude Desktop, Claude mobile, Claude Code, and Cowork. The requirements you meet for one of these products are therefore the requirements for all five.

That shared set includes a rule that comes from Claude Code. Its OAuth flow uses a loopback redirect, meaning a redirect back to the user's own machine. Your authorization server has to match that redirect without regard to the port, and it has to do so for `localhost` as well as for `127.0.0.1`.